The `_` prefix has a general meaning in the Anthropic Python SDK: a property, method or module whose name starts with it is private, unless it is documented otherwise. `_request_id`, which carries the value of the `request-id` response header, is such a documented exception. It is public despite its spelling, so application code may read `message._request_id` on the object returned by `client.messages.create()`.